MCP tunnels, provided with Claude Managed Agents, let teams connect Claude to Model Context Protocol (MCP) servers that run inside their private network. They address a different question from self-hosted sandboxes, another Managed Agents option. Self-hosted sandboxes control where the agent's code executes, while MCP tunnels control how Anthropic reaches MCP servers in the customer's network. Anthropic describes the pair as giving a team the ability to control exactly what stays inside its boundary.